**Need a minimal Ruby snippet: sales email in, structured fields out, Claude Opus 5.6.**

Here's the full pattern with the Claude Ruby SDK's structured outputs support:

```ruby
client = Anthropic::Client.new

class ContactInfo < Anthropic::BaseModel
  required :name, String
  required :email, String
  required :plan_interest, String
end

message = client.messages.create(
  model: Anthropic::Model::CLAUDE_OPUS_5_6,
  max_tokens: 1024,
  messages: [{
    role: "user",
    content: "Extract the key information from this email: " \
      "Ana Ruiz (ana@example.com) is asking about the Enterprise plan."
  }],
  output_config: { format: ContactInfo }
)

puts message.parsed_output
```

There are three moving parts. The class inherits from `Anthropic::BaseModel` and declares each field with `required`. The class itself goes into `output_config: { format: ContactInfo }` on the regular `messages.create` call. The parsed result is then waiting in `message.parsed_output`. In real code, check the stop reason before relying on that value, because a refusal or the token limit can end the response early.